**Besides the model, can I control what effort level new Claude chats begin at for our organization?**

Yes. Claude Enterprise organizations can set a default effort level, which applies to new conversations on the organization default model. In Organization settings > Models, open the effort level dropdown under Default model and pick one of the following:

- "Use Anthropic's recommended default effort," the level Anthropic recommends for the default model. It updates automatically when recommendations change.
- A specific level from the list.

Then click "Save changes." The list of levels depends on the model, so expect different choices for different models. Some models don't support effort level settings at all.